**Q: I'm new to evaluating Claude plugins. What does the marketplace page for nCino Mortgage Admin MCP claim about how it is secured?**

The Claude marketplace listing for nCino Mortgage Admin MCP sums it up in one line: "Secured with OAuth 2.0 and PKCE, permission-aware, and fully audited." OAuth 2.0 and PKCE are the two security mechanisms that it names. For the other two terms, the same listing gives more detail, saying that every action runs against the user's existing permissions and that every action is written to the audit trail. These are the listing's own descriptions of the plugin, which administrators use to manage nCino Mortgage users from Claude.